A PHP job that sends the same long instructions to the Claude API many times needs evidence that prompt caching is working. That evidence arrives with each response. The message object from the Anthropic PHP SDK reports token usage, and two of its fields concern the cache: `$message->usage->cacheCreationInputTokens` and `$message->usage->cacheReadInputTokens`. Logging them on every call shows the cache hits.

```php
error_log(sprintf(
    'cache creation=%s read=%s',
    $message->usage->cacheCreationInputTokens,
    $message->usage->cacheReadInputTokens,
));
```